**Q: The road trip planner fetches the whole event log every time the stream reconnects. That's redundant, isn't it? The stream should replay what I missed.**

It won't, so the fetch has to stay. The road trip planner quickstart in `anthropics/claude-quickstarts` reads a Claude Managed Agent session's event stream through an EventSource, and that stream is a tail, not a replay. Previews, the live partial events streamed during a turn, are never persisted.

For that reason, every EventSource connect or reconnect re-fetches the event log through `/api/session` before the client trusts the tail. The quickstart's CLAUDE.md warns against removing it: "Do not "optimize" that fetch away. It is the entire resume story." Without that fetch, the app has no mechanism for resuming a session.